A sixth-grade teacher asks Claude for a lesson in which students read about ancient trade routes and also practice comprehension skills. It could be a history lesson or a reading lesson, and she wonders how the choice gets made.

Step 0 of Anthropic's `k12-lesson-plan-creation` skill tells Claude to determine the subject from the prompt and any prior conversation, then read the matching reference file:

```
math           → references/math.md
ELA            → references/ela.md
science        → references/science.md
social studies → references/social_studies.md
```

These paths are relative to the folder holding the skill's SKILL.md, and the files hold each subject's pedagogy and output mapping. If the subject is genuinely ambiguous, or the prompt spans multiple subjects as hers may, the skill has Claude ask about it in Step 1, the clarifying step.